A practice manager at an architecture firm, an owner of its Claude Team plan organization, had memory enabled for the whole staff. A colleague complained that Claude recalled her projects but kept declining to save a dietary health detail she mentioned when planning site-visit lunches.

On Team and Enterprise plans, memory and sensitive topics in memory are two separate organization controls. Sensitive topics are personal areas such as health, religious beliefs and politics. Enabling memory doesn't enable them. Allowing sensitive topics for the organization isn't enough either: nothing in those categories is saved until each user opts in personally. The colleague therefore needs the organization to allow sensitive topics, and then she turns on Include sensitive topics in memory in Settings > Your Claude (Settings > Memory in the older Settings layout). Claude saves such topics from that point forward, not retroactively.